**Inference hooks: what the feature does**

Inference hooks are a Claude Enterprise feature that routes selected content to an AI security server, an HTTPS service that the organization picks, before Claude works on that content. Each item is held until the server returns a verdict of allow or deny. The organization chooses what gets checked, and the default selection is prompts and tool calls. A beta capability extends the checks to uploaded files and to their Microsoft Purview sensitivity labels, also called MIP labels.